# Runbook note for IT admins: an Office crash or hang reported with Claude for M365

Windows, Office, and Claude each keep a record of what happened. The time of the problem is the key to all of them.

**Help the user recover.** If Office closed during a Claude for M365 request, the user reopens the file and looks for the Document Recovery pane. In Excel, File, Info, Manage Document, Recover Unsaved Workbooks is also available. The user's next attempt should be a new chat with a smaller request.

**Get the report.** Ask the user to select More options in the Claude pane and then Download Transcript. The resulting file contains the user's chat. The user sends it, with the time of the problem, through the usual support channel.

**Check the Windows records.** These exist on Windows only. Reliability Monitor shows a daily timeline of crashes and hangs. Press Windows+R and run:

```text
perfmon /rel
```

Event Viewer separates the two failures: event 1000 is a crash and event 1002 is a hang. Windows Error Reporting files cover both crashes and hangs.

**Check the Office record.** The Office Telemetry Log, also Windows only, lists add-in CPU and error events. It is off until an admin enables it by turning on the `EnableLogging` policy, and it records events only from then on.

**Search your collector last.** Your OpenTelemetry collector has a trace for every user turn. Look for traces at the time the user reported.